**I've tried installing Claude Code on my little cloud server twice now, and both times it died with exit code 137. It's Linux and doesn't have much RAM. What are my options?**

On Linux, exit code 137 means the process received SIGKILL, and on a low-memory host the sender is usually the kernel's out-of-memory killer. You have three remedies:

1. Add swap space, which uses disk as overflow memory so the install can finish on limited physical RAM.
2. Close other processes so that more memory is free during the install.
3. Move to a larger instance if you can. Claude Code requires at least 4 GB of RAM.

After applying one of them, run the installer again:

```bash
curl -fsSL https://claude.ai/install.sh | bash
```